Every night Mei saves the list of GitHub repositories that a Claude Tag Bundle grants Claude, and she compares it with a list of her own sorted case-sensitively. Her diffs fill with false changes around capital letters. The ordering rule of the Claude API's beta Get Bundle Repositories endpoint removes that noise once she copies it. Both `repositories` (write access) and `read_only_repositories` (read-only access) are sorted by code point after lowercasing, so she should lowercase entries for comparison when ordering her own list.

The spelling of the entries themselves follows GitHub: each one appears as GitHub spells it now. If an owner or repository has been respelled since she recorded it, the response carries the present spelling and her stored copy needs updating.